Lowering `max_tokens` on a request to an older Claude model can break a call that uses a thinking budget. Once the budget reaches or passes the new limit, the Claude API responds with HTTP 400, and equal values count as a failure too. On older models that still take the field, the condition to check before sending is that `budget_tokens` is less than `max_tokens`.